Regular usage limits apply when Claude translates an in-person conversation on a phone. A Pro, Max, or Ultra subscriber who sets an iPhone or Android phone between two speakers and has Claude translate is using part of those normal limits. The feature involved is live translation, which is offered in beta in Claude for Android and in Claude for iOS, where it is iPhone only.